**Claude for Intune: plan, device and license requirements**

Claude for Intune, the managed version of Claude for iOS, has several prerequisites to check before setup. Among them:

- The organization has an Enterprise plan.
- The organization uses Microsoft Intune, and the admin can access the Microsoft Intune admin center.
- Devices run iOS or iPadOS version 18.0 or later.
- Each employee who will use the app has a Microsoft Intune license.